**I used `"source": "url"` with a git repo address for a plugin, so the same thing should register a whole marketplace in Claude Code settings, shouldn't it?**

No, `url` has a different meaning in each place. A plugin source, written in a `marketplace.json` entry, says where one plugin comes from, and there `url` means any git repository. A marketplace source says where Claude Code fetches the marketplace file, and there `url` means a direct link to a `marketplace.json` file.

The two lists of types overlap only partly. `url`, `github`, and `npm` are valid as both kinds. `git` exists only as a marketplace source. `git-subdir`, `archive`, and `command` exist only as plugin sources.